When Anthropic has verified a plugin developer's identity, the Claude plugin marketplace marks that developer's plugins with the Verified developer tier. One developer holding this tier is Thinh Le, credited as the maker of a plugin with five stage skills and five role agents for AI coding agents. That plugin is listed as Harness Loop by Thinh Le.